In `ant`, Anthropic's CLI for the Claude API, the request body is built for you rather than typed as raw JSON. Typed flags such as `--model` and `--max-tokens` are one source for the body, and YAML passed on stdin (standard input) is another. The CLI accepts YAML or JSON files as input too. With `curl`, by comparison, the developer writes the JSON body by hand.